# The gateway as inference provider in Claude Desktop on 3P

Claude Desktop on third-party (3P) does not have to talk to a model provider directly. An organization can host an LLM gateway, such as LiteLLM, Portkey, or an in-house proxy, and set it as the app's inference provider. Sessions in the Claude tab and the Code tab then send their model requests to the gateway. The gateway forwards each request to the provider that serves the Claude models, and the responses return along the same path.

For this arrangement to work, the gateway must implement the Anthropic Messages API. Three endpoints matter, and only one of them is mandatory.

| Endpoint | Status | What it gives Claude Desktop on 3P |
|---|---|---|
| `POST /v1/messages` | Required | Carries model requests; must support streaming and tool use |
| `GET /v1/models` | Optional | Lets the app discover the available models |
| `GET /api/oauth/usage` | Optional | Shows users their own limits, with a notice when they are near one |

A gateway that answers `POST /v1/messages` but lacks either streaming or tool use does not meet the requirement, since both are part of it.

The two optional endpoints differ in what their absence costs. Without `GET /v1/models`, discovery is unavailable, and the administrator has to list the models. `GET /api/oauth/usage` is what lets users see their limits, and it has an exception tied to the credential: the app doesn't use it with a static API key. A deployment that authenticates with a static key gains nothing from implementing that endpoint.